**I'm new to all this and slightly skeptical. If people in Australia complain to the eSafety Commissioner about something online, what does it actually do with the complaints?**

Investigating complaints is one of its functions. The eSafety Commissioner is the independent online safety regulator of the Australian Government, and alongside investigating it helps to stop online risks, remove them and limit their impact. If you use Claude and want to bring something to the regulator's attention, Anthropic's Claude Help Center article "Report a Concern: Australian DIS Standard compliance" links to instructions for referring a matter to the Commissioner.